Jonas extended his support-desk agent with a few shortcuts. It passes copied text to a shell script, saves window titles into the team's reference database, and posts whatever a ticket page shows to a chat channel.

Each shortcut breaks a safety rule for code built on the beta computer toolset (`computer_toolset_20260801`) in the Anthropic Python SDK, the `tools[]` entry that lets a model take screenshots, click and type through a driver that the developer writes. The screen is to be treated as untrusted. Screen contents, window titles and clipboard text must never be executed, stored as trusted or forwarded unchecked.

The reason is that a page, a document or a message on that desktop can be trying to trigger consequential actions. Jonas needs to check each of these values before his code runs it, records it as trusted or sends it elsewhere.